**A Python Messages API call with a cached, citable plain text document**

`client.messages.create` in the Anthropic Python SDK accepts a `document` block that is both citable and cached, followed by a `text` block holding the question. Here `long_document` is a string that must reach the minimum cacheable length.

```python
client = anthropic.Anthropic()

response = client.messages.create(
    model="claude-opus-5-6",
    max_tokens=1024,
    messages=[{
        "role": "user",
        "content": [
            {
                "type": "document",
                "source": {"type": "text", "media_type": "text/plain", "data": long_document},
                "citations": {"enabled": True},
                "cache_control": {"type": "ephemeral"},
            },
            {"type": "text", "text": "What does this document say about API features?"},
        ],
    }],
)
```

`claude-opus-5-6` can answer with citations, and subsequent requests that send the same document benefit from its cached content.